Monday mornings at a bicycle manufacturer begin with a chore: someone signs in to the project tracker, copies a fresh access token and pastes it into the settings of the warranty-claims agent, because last week's token has expired.

Claude Managed Agents can take over the renewal. The tracker is reached as an MCP (Model Context Protocol) server, and its login sits in a vault, the credential store that Anthropic manages. Vaults offer two credential types for MCP servers, `mcp_oauth` and `static_bearer`. Of these, `mcp_oauth` is the one whose tokens are refreshed automatically, using the standard OAuth 2.0 `refresh_token` grant.

The developer saves the login as an `mcp_oauth` credential, includes the `refresh_token`, sets `mcp_server_url` to the tracker's endpoint, and lists the vault in `vault_ids` when creating sessions. The `refresh_token` and `access_token` fields are write-only, so API responses never show them.